**What changes between iterations when polling a paused Skill?**

*Python SDK. Looping on `pause_turn` for Agent Skills. What gets updated per pass, and what stays fixed?*

Two things update: `messages` gains the paused response's content as an assistant message, and the container `id` comes from the latest response. The `skills` list and `tools` stay identical. Check `response.stop_reason` after every Messages API call, and bound the continuations with `max_retries = 10`. Here `response` and `messages` come from the first call:

```python
max_retries = 10
for _ in range(max_retries):
    if response.stop_reason != "pause_turn":
        break
    messages.append({"role": "assistant", "content": response.content})
    response = client.messages.create(
        model="claude-opus-5-6",
        max_tokens=4096,
        container={
            "id": response.container.id,
            "skills": [
                {
                    "type": "custom",
                    "skill_id": "skill_01AbCdEfGhIjKlMnOpQrStUv",
                    "version": "latest",
                }
            ],
        },
        messages=messages,
        tools=[{"type": "code_execution_20250825", "name": "code_execution"}],
    )
```

`pause_turn` marks a long-running Skill operation that the API paused. Dropping the `id` starts a new container and loses the turn's earlier files.